The same grant-tracking agent behaves in two ways. Started from the developer's application, it is rejected with a 400 error. Started by its nightly schedule, it runs but finds nothing on a foundation's website.

Both symptoms have one cause in Claude Managed Agents (beta). The environment uses `limited` networking, and an enabled web tool has an `allowed_domains` entry, the foundation's site, that falls outside the environment's `allowed_hosts`. Creating a session then fails with a 400 error, as does a session update that adds such an entry. A session that a deployment starts, on its schedule or by a manual run, is created anyway, and the tool returns nothing from hosts outside `allowed_hosts`.

The developer either removes the entry or adds the host to `allowed_hosts`, which also opens it to code in the sandbox.